**Q: My understanding is that the ip-legal `/clearance` skill looks for defects in the mark itself before it touches any database. True?**

True. In Anthropic's claude-for-legal repository, the skill runs its knockout check ahead of any database search. That check covers intrinsic problems, meaning defects that kill a trademark regardless of prior registrations. There are eight bars:

- generic
- descriptive
- deceptive or deceptively misdescriptive
- primarily geographically descriptive or deceptive
- primarily merely a surname
- false connection
- prohibited matter
- functional, for design marks and trade dress

Claude is told to assess each one plainly and flag it where it applies. The search for similar prior marks comes afterward, and the whole run is a triage and not a clearance opinion.